**Promotional credits and usage run through a linked platform**

A customer holding promotional credits in its Claude Console organization shouldn't assume that they will cover Claude requests a platform runs on its behalf, since certain promotional credits are excluded. Payment for those requests comes from the prepaid balance or goes on the invoice. Which credits count may also shift over time, because Anthropic can revise the eligibility list when its credit programs change. These rules govern linked billing, the beta in which a customer links its organization to a platform's app.